Two Go import paths end in `bedrock`, and they do different jobs for a program that works with Claude on Amazon Bedrock. To run Anthropic's example that lists available models, the program needs AWS's Bedrock client at `github.com/aws/aws-sdk-go-v2/service/bedrock`. To get Bedrock support in Anthropic's Go client SDK, it needs the package under `anthropics/anthropic-sdk-go`:

```bash
go get github.com/anthropics/anthropic-sdk-go/bedrock
```